**We moved from the Messages API to Claude Managed Agents. Where in the agent config do I set `thinking.display` to `"updates"`?**

You can't set it there. An agent in Managed Agents has no `thinking` field, so it has no display setting. The beta setting that shows progress updates, the short notes Claude writes between tool calls, is available only on the Messages API, where it needs the `thinking-display-updates-2026-08-18` beta and a supported model such as Claude Opus 5.5.

With Managed Agents, follow an agent's progress through session events instead.